**Finding results and paging state in a Code Artifacts reply**

A client that lists Artifacts through the Claude Compliance API needs the records themselves, a signal that more may follow, and a way to ask for them. The 200 response of `GET /v1/compliance/apps/code/artifacts` supplies these as three top-level JSON keys. The Artifact objects arrive in an array called `data`. The true-or-false signal is `has_more`, and the token for the next request is `next_page`. A short or empty array does not mean that List Code Artifacts has finished, because a token may still be set.